A sales role-play simulator escalates its pretend customer's mood by inserting new instructions mid-chat, and it turns up effort for the final negotiation turn. The developer is picking backup models for declined turns.

In server-side fallback (beta on the Claude API, header `server-side-fallback-2026-07-01`), a request with mid-conversation changes needs every model in its `fallbacks` list to support `system` messages. Claude Sonnet 5 doesn't support them, so it can't be on this simulator's list.

Dropping the mood changes wouldn't lift the limit while the effort change remains. Per-message effort is itself a `system` message, so the same rule applies to it. One model handles it silently: Claude Opus 4.8 ignores per-message effort and returns no error, so a negotiation turn that it answers doesn't get the raised effort.